`docker compose up` carries two conditions when you run it for a self-hosted Claude Managed Agents server, for example while fixing risk detection. First, the terminal must have no `ANTHROPIC_`, `CMA_`, `SSL_CERT_`, or proxy variables set. Second, the command must use the same `COMPOSE_FILE` value or the same `-f` options that started the stack. Both conditions are about Docker Compose deployments.